Who decides which returned reasoning stays in a Claude API context? The model does, without any manual removal. Some Claude models hold thinking blocks from every earlier turn, and others hold only those of the turn still under way. When that built-in choice doesn't fit, whether the application wants more retained or less, the feature that overrides it is thinking block clearing, which also applies to progress updates.